`--git-host-rewrite` is the flag to check when a Claude Code self-hosted session reports a missing branch that does exist and the runner has no `checkout` hook. Without that hook, the runner fetches the branch itself. If a rewrite applies to the repository, confirm that the host it rewrites to has the branch under the same name, and push the branch there if it doesn't. Runners execute cloud sessions inside your network; self-hosted environments are in public beta on Team and Enterprise plans.